**Why the example insurance bot always quotes 100 USD**

Every vehicle and driver gets the same premium, 100 USD per month, from the quote function in Anthropic's Python support chatbot for Claude. The result arrives after a simulated 1-second delay, because the function body is only these two lines:

```python
time.sleep(1)
return 100
```

To produce real prices, a developer can replace them with a request to an HTTP endpoint or a database lookup. The placeholder to edit is the stub `get_quote(make, model, year, mileage, driver_age)` in `config.py`.